Claude Code offers an update to the code-modernization plugin only when the plugin's version number has changed, according to the plugin's changelog in anthropics/claude-plugins-official. For that reason, each release of code-modernization, the plugin for understanding and modernizing legacy codebases, is given a fresh number. The place where that number is written is the file `.claude-plugin/plugin.json`.